Which limit does a stream request count against? In Claude Managed Agents, currently in beta, streaming is grouped with retrieving and listing, and that group may receive 1,200 requests per minute from one organization. The group is called the read endpoints. A dashboard that lists sessions, retrieves one and then streams its events is making reads at all three steps. The organization's spend limits and usage-tier rate limits also continue to apply.